**Finding how a vault credential authenticates**

Someone inspecting a vault's credentials through the Anthropic Terraform provider (public beta) will find authentication details under three read-only names: `environment_variable`, `mcp_oauth` and `static_bearer`. All three sit one level below the same parent, present on each credential that the `anthropic_beta_vault_credentials` data source returns. That parent, described as the authentication configuration for the credential, is `auth` within the `items` list, written `items.auth`.

```hcl
locals {
  first_auth = data.anthropic_beta_vault_credentials.example.items[0].auth
}
```